The gotchas file of social-content-engine, a skill in Anthropic's small-business plugin, warns against presenting a partial carousel of Canva designs. It says that an owner who sees one "Show Image" gray rectangle among real previews loses trust in the rest of the carousel, even though those designs are fine. Its example of what to avoid:

```
Week 1 designs are ready:
[Option A — real preview]
[Option B — real preview]
[Option C — real preview]
[Option D — Show Image placeholder]
Which one should I use?
```